**Q: I've worked with plenty of REST APIs, so I assume redacting a memory version in Anthropic's beta memory stores API means sending DELETE to the version's URL. Is that it?**

No. Redaction in Anthropic's beta API uses POST, and it has its own path, formed by adding `/redact` to the address of the memory version:

```
POST /v1/memory_stores/{memory_store_id}/memory_versions/{memory_version_id}/redact
```

The operation is named Redact a Memory Version. It needs two identifiers in the path: `{memory_store_id}` for the memory store and `{memory_version_id}` for the version to be redacted, where a version is the record of one change to a memory. Without the `/redact` suffix, the same path is the one used with GET to retrieve that version.